Every "your Claude spending cap has been set" email from Darius's internal notifier lands in the inbox of the same administrator, never with the employee whose cap it is. His script picks the recipient from `user_id` on each new cap event.

That field is the cause. In the Claude Compliance API feed (`GET /v1/compliance/activities`), the activity `extra_usage_spend_limit_created` records that a usage credit spend limit was created. Its `user_id` field is deprecated, and it holds the tagged ID of the admin who performed the action, not the target member.

To reach the right person, Darius should read `spend_limit_id`, the tagged ID of the spend limit, and use it to look up the target member. Both fields are optional and nullable, so the notifier needs a path for events where `spend_limit_id` is missing.